**Picking a "run again at" time for workout plans**

Each Sunday, a fitness app generates weekly workout plans by calling the Claude API over plain HTTP. Its scheduler stores a "run again at" timestamp for any job rejected with a 429, and the developer currently fills it with five minutes from now, a number chosen by feel.

The response itself supplies a better value. The `retry-after` header on a 429 states how long to wait before retrying, in seconds. Adding that number to the current time gives the timestamp.

The scheduler also needs a branch for a missing header. A 429 caused by the usage tier's monthly spend cap comes without `retry-after`, and retrying it fails until access resumes. On the Messages API, `error.details.error_code` equal to `enforced_spend_limit_reached` confirms that case. Such jobs should be held instead of being given a fallback delay.